**Our paid media recap is due first thing every Monday. Can Cowork do it automatically?**

Yes. In Claude Cowork, type `/schedule` in the prompt, or open Scheduled in the sidebar. This example automates a weekly recap using `/performance-report`, the reporting skill from the Marketing plugin:

```
/schedule Every Monday at 8am, run /performance-report against the connected ad platforms for this campaign, refresh the artifact, write the recap deck to the performance folder, and post the top-three digest to #paid-media.
```

On each run, your customized skill pulls fresh data, refreshes the shared artifact, rebuilds the deck, and posts the digest automatically. Here, `#paid-media` and the performance folder are example destinations, so substitute your own channel and folder.